A Python script for a library's event calendar asks Claude to pull details from flyers. The developer has attached a schema and now wants a dictionary to store, but is unsure where in the response object the data lives.

With structured outputs, which make Claude's reply follow the JSON schema in the request, the JSON arrives in the response's text content block. In the Python SDK, she picks the block whose `type` is `"text"` and parses it:

```python
import json
import anthropic

client = anthropic.Anthropic()

response = client.messages.create(
    model="claude-opus-5-6",
    max_tokens=1024,
    messages=[{"role": "user", "content": "Extract the event: Poetry Night, free entry."}],
    output_config={
        "format": {
            "type": "json_schema",
            "schema": {
                "type": "object",
                "properties": {
                    "title": {"type": "string"},
                    "free": {"type": "boolean"},
                },
                "required": ["title", "free"],
                "additionalProperties": False,
            },
        }
    },
)
text = next(block.text for block in response.content if block.type == "text")
event = json.loads(text)
```

`text` is a JSON string, and `json.loads` turns it into the dictionary.